A meal-kit company's substitution helper sets aside a fixed number of tokens for the model to reason, then prints whatever arrives first in the reply. Pointed at Claude Haiku 5.5, its Messages API requests fail.

The cause is the thinking setting. Claude Haiku 5.5 returns a 400 error for `{"type": "enabled", "budget_tokens": N}`, the form Claude Haiku 4.5 used. The replacement is adaptive thinking, which takes no token budget in this setting:

```json
{
  "model": "claude-haiku-5-5",
  "max_tokens": 16000,
  "thinking": { "type": "adaptive" },
  "messages": [{ "role": "user", "content": "Swap for tamarind paste?" }]
}
```

The response handling needs a fix too. A response is a list of content blocks, and code should choose among them by `type` instead of treating the first one as the answer. Deleting the `thinking` field does not avoid this work, because Claude Haiku 5.5 runs such requests with adaptive thinking.